A help desk lead wants to email the people behind old internal pages made with Claude and ask whether those pages are still in use. The List Code Artifacts endpoint of Anthropic's Compliance API (`GET /v1/compliance/apps/code/artifacts`) reports each Artifact's owner in two places. In the example response, user identifiers are tagged IDs with the `user_` prefix:

```json
{
  "owner_user_id": "user_01WxYzAbCdEfGhJkMnPqRsTu",
  "user": {
    "id": "user_01WxYzAbCdEfGhJkMnPqRsTu",
    "email_address": "jane.doe@example.com"
  }
}
```

He reads the address from `user.email_address`. The `user` object is null if an agent session published the Artifact, the owner's account was deleted, or the owner is no longer a member of an organization the key may read. `owner_user_id` is null for Artifacts published by an agent session, but once set it survives account deletion.